An online furniture shop runs an agent every hour to rewrite product descriptions. The catalog is being migrated this weekend, and the developer wants the hourly job to stop firing without cutting off the rewrite that is already halfway through. She also wants to try one run by hand against the new catalog.

The job is a scheduled deployment in Claude Managed Agents (beta), which starts agent sessions on a cron schedule, and pausing it fits her needs. With the Python SDK, where `deployment` is the deployment object:

```python
client.beta.deployments.pause(deployment.id)
```

From this call onward, scheduled triggers are suppressed. The session started by the previous run carries on. The deployment's `paused_reason` becomes `{"type": "manual"}`. Manual runs through the `run` endpoint remain allowed during the pause, so her test is one line:

```python
run = client.beta.deployments.run(deployment.id)
```